**Post-incident write-up: a tool ran with `{}` in a Java streaming agent**

*Setting.* A team's Java service streams Claude responses with the Anthropic Java SDK and executes the requested tool calls in its own loop. One of its tools, `create_ticket`, files a bug report from the arguments that Claude supplies.

*What happened.* A blank ticket appeared in the tracker. The service had taken a tool call from the final message and run it at once, and the call's input was the empty object `{}`.

*What was already right.* The service did not stitch deltas (the incremental pieces of a streamed reply) together by hand. It let `MessageAccumulator` build the final message, including content, tool calls, stop reason and usage:

```java
MessageAccumulator accumulator = MessageAccumulator.create();
try (StreamResponse<RawMessageStreamEvent> streamResponse = client.messages().createStreaming(params)) {
    streamResponse.stream()
        .peek(accumulator::accumulate)
        .flatMap(event -> event.contentBlockDelta().stream())
        .flatMap(deltaEvent -> deltaEvent.delta().text().stream())
        .forEach(textDelta -> System.out.print(textDelta.text()));
}
Message message = accumulator.message();
```

It also called `accumulator.message()` only after the stream had been consumed completely, which matters because that method throws unless the stream was read to its end.

*Cause.* The team had treated a successful `accumulator.message()` call as proof that every tool call inside was usable. With `MessageAccumulator`, tool input comes back as `{}` in two cases: when the input was cut off, and when it isn't valid JSON.

*Fix.* Before any tool executes, the loop now makes two checks. It reads `stopReason()` to learn why the response ended, and it inspects the tool input itself for the fields that `create_ticket` needs. A call that fails either check is not run.